**Q: I want to adapt some of the notebook code from the Claude Skills Cookbook for my own project. I'm fairly sure it's MIT licensed. Is that right?**

Yes. The Claude Skills Cookbook is provided under the MIT License, according to its README, which points readers to the LICENSE file for details. The cookbook lives in the `skills/` directory of Anthropic's `anthropics/claude-cookbooks` repository on GitHub. It is a guide to Claude's Skills feature, where Skills are organized packages of instructions, executable code and resources that give Claude specialized capabilities for specific tasks. These commands fetch the repository and open that directory:

```bash
git clone https://github.com/anthropics/claude-cookbooks.git
cd claude-cookbooks/skills
```